Neither `allowedMcpServers` nor `deniedMcpServers` affects one kind of MCP server in Claude Code. When the app that launches a session registers a server that runs in-process, Claude Code loads it without merging the lists, without consulting the denylist and without consulting the allowlist. These are the servers with `type: "sdk"`. The exception to the exemption is the desktop app's connectors, which have their own controls and are not among the servers that bypass every check.